**Getting a 404 `thread_not_found` from the Claude Messages API. Now what?**

Replay the conversation. That error comes from message threads, the beta feature (header `message-threads-2026-08-12`) that keeps a conversation on the server for a short time. A continue request returns a 404 with the code `thread_not_found` when the API can no longer continue the thread. To recover:

1. Assemble the full conversation from your own copy, including the new messages you were trying to send.
2. Send it in a new request with `"thread": {"type": "create"}`, and include `system` and `tools` again.
3. On the next turn, send `"thread": {"type": "continue", "previous_message_id": "<previous id>"}` using the `id` of that new response.